A manufacturing engineer has worked out operations for a bracket from its 3D model, but the estimator has not yet reviewed them. He also suspects the drawing changed since. He asks whether those hours can go into the price.

The quote-build skill in Claude for Manufacturing checks the geometry estimate's `approval.status`. A value of `confirmed` means the estimator passed Gate 3, the estimator's approval of this model, tolerance reading and operation list. A value of `draft` is unconfirmed, and no hours derived from it reach a quote unless the estimator says so in this run. If that happens, the internal sheet records who said so and that the model was unconfirmed.

The drawing change is checked separately. If the estimate's `drawing_revision_priced_to` differs from the intake line's `revision`, the skill blocks, because that estimate is for another part.